**Stop re-explaining the same job every Monday**

Priya puts together a weekly sales summary for a furniture wholesaler. Every Monday she opens Claude, points it at the same spreadsheets folder, pastes the same formatting rules and adds the same dashboard address before any real work begins.

A Cowork project removes that setup. It collects what Claude needs for a recurring area of work: the local folders to read and write, standing instructions, useful links and a dedicated memory store. When Priya starts a session inside the project, Claude already has that context.

She should know one limit before telling her team about it. Cowork projects live on her computer. They aren't synced to the cloud and aren't shared with other people, so a colleague won't see the project she built.